**Q: If an MCP tool schema says `"x-mcp-header": "Region"`, is the header just called `Region`?**

No, it is `Mcp-Param-Region`. In SEP-2243, the Model Context Protocol proposal on headers for the Streamable HTTP transport (created 2026-02-04, status Final), `x-mcp-header` is the annotation that marks a tool parameter for mirroring into an HTTP header. Its value provides only the name portion of the pattern `Mcp-Param-{name}`. A parameter annotated with `"x-mcp-header": "TenantId"` therefore travels as `Mcp-Param-TenantId`.

The header name comes from the annotation's value and not from the parameter's own name: a parameter called `tenant_id` with that annotation still yields `Mcp-Param-TenantId`. SEP-2243 preserves the accepted design, and the current MCP specification is the authority on requirements today.